**Q: I'm new to our HR team and still learning the setup. My manager says the Justworks Official MCP Server in Claude has a tool for inviting people, on top of looking them up. Did she get that right?**

She did. The Justworks Official MCP Server, which connects a Justworks account to Claude, includes a tool, or named operation, called `invite_member`. Its other member tools include `list_members`, `get_member_by_id` and `list_custom_field_values_by_member_id`, whose names refer to listing members, getting a member by ID and listing custom field values by member ID. The server also offers `list_health_enrollments`. Its Claude marketplace listing names member rosters among the data available to HR admins.